`[spawn]` lines in the output of the Claude Cookbook orchestrator-pattern notebook signal that the Managed Agents orchestrator delegated work to its workers. A run with none of them is one to watch for: the frontier orchestrator answered from its own knowledge without delegating. In that case a frontier round-trip was paid for nothing, and the cheap workers never took on any reading.